Office can still be busy after you press Stop or after Claude reports that a step took too long. That is expected in Claude for M365: what ends at that moment is Claude's waiting, while the step already handed to Office continues to run. To recover from a timeout, wait until the app responds again, save, and make your next request a smaller piece of work.